When a platform records a policy attestation through the beta User Profiles API of the Claude API, it has two choices of `type` for saying how it established the attestation: `list` or `policy`. The third value found on recorded attestations, `unspecified`, is not among them. The two permitted shapes are `BetaUserProfilePolicyAttestationListMatch` and `BetaUserProfilePolicyAttestationDefinition`, and their union is the type named `BetaUserProfilePolicyAttestationParams`.